**Q: On my Mac, I'd like the agent to start a dev server inside the TypeScript Agent SDK sandbox and hit it on localhost. Which knob do I turn?**

Turn on `allowLocalBinding`. It belongs to `SandboxNetworkConfig`, the `network` object inside the `sandbox` option of `query()` in the TypeScript Agent SDK. On macOS, it allows processes such as dev servers to listen on ports and connect to localhost. The default is `false`, so you have to set it yourself:

```typescript
options: {
  sandbox: {
    enabled: true,
    network: {
      allowLocalBinding: true
    }
  }
}
```

Like the other network settings, it applies to sandboxed Bash commands when `enabled` is `true` in the parent `SandboxSettings`.